When should the bulk of a set of shared-prefix Claude requests go out? The moment is right after the first, single-request job finishes, since that job writes the common prefix to the 1-hour cache. A developer learns of that moment by monitoring the job, then submits the remaining requests without delay. Watching the job and sending promptly completes the most cost-effective way to combine 1-hour prompt caching with the Message Batches API.